**When an MCP access token lacks a scope**

An MCP client can be missing a permission when it first authorizes, or later, when a request fails with a response like this one:

```http
HTTP/1.1 403 Forbidden
WWW-Authenticate: Bearer error="insufficient_scope",
                         scope="files:write"
```

Version 2026-07-28 of the Model Context Protocol authorization specification recommends (SHOULD) that the client either deal with such an error by another appropriate means or ask for a new access token that carries more scopes. Asking for that wider token is called the step-up authorization flow.